**Q: For beta features like agents and sessions, I assume I have to pass the `anthropic-beta` header by hand in the `ant` CLI. Which flag does that?**

You normally don't pass it at all. The `ant` CLI for the Claude API groups resources that are in beta, including agents, sessions, deployments and environments, under the `beta:` prefix. Any command in that namespace attaches the right `anthropic-beta` header for its resource automatically:

```bash
ant beta:agents retrieve --agent-id agent_01...
ant beta:sessions:events list --session-id session_01...
```

A `--beta <header>` flag does exist, but its purpose is to replace the default header. Reach for it only when you want something other than what the CLI sends, such as opting into a different schema version.